**Moving Claude calls to `/v1/messages/batches`: data handling**

*Switching from single Messages calls to batches. Anything change retention-wise?*

Yes. Batch processing on the Claude API requires async storage and retains data for 29 days. Standard Messages API calls are eligible for zero data retention and HIPAA readiness, but batches qualify for neither Legacy ZDR, Enterprise Frontier Safeguards ZDR (EFS ZDR, beta), nor HIPAA readiness. Organizations with HIPAA readiness enabled shouldn't put protected health information in a batch.

Availability can change too. Under EFS ZDR, or with Anthropic Human Review turned off, the Batch API refuses new batches for some organizations. The refusal isn't universal, so an accepted batch is still outside your ZDR arrangement and follows the 29-day retention.